**New to this: the model never uploads files through my browser driver in the Anthropic Python SDK. What do I have to turn on?**

The `file_upload` member of `browser_toolset_20260801` is off by default. Enable it in `configs`, pass a `confirm` callback (it cannot be enabled without one), and pass a `file_policy`, because uploads are refused when that is unset.

```py
from anthropic.tools.browser import BetaLocalFilePolicy

browser = MyBrowser(
    backend,
    configs={"file_upload": {"enabled": True}},
    confirm=confirm,
    file_policy=BetaLocalFilePolicy(
        upload_roots=["/task/uploads"],
        download_dir="/task/downloads",
    ),
)
```

`MyBrowser` is your subclass of `BetaAbstractBrowserToolset20260801`, and it must also implement `file_upload`. `confirm(context)` is your approval function, and only `True` approves a call. Have it ask a person for every upload, since `file_upload` lets the page being browsed read files from the browser host. Create the upload roots first.